Webflow appears on the Claude Marketplace as an "Agentic Web Marketing Platform" that is powered by Claude. The product is used to build, manage, and optimize digital experiences and high-performing websites. Its built-in tools are meant for four kinds of users: marketers, designers, developers, and agents. Software agents are therefore named as users of the platform alongside the human roles.